A platform engineer serves app settings from a server at one company domain, and one of those settings points to a private Google Cloud endpoint on a different host. Test laptops behave as though the endpoint was never configured.

The cause is origin pinning in Claude Desktop on 3P with Google Cloud's Agent Platform (formerly Vertex AI). The key `inferenceVertexBaseUrl`, which holds a Private Service Connect endpoint, is origin-pinned: a URL delivered by a bootstrap server (the server that hands configuration to the app) must share the origin of `bootstrapUrl`, or Claude Desktop drops it.

He has two ways out. Setting `bootstrapOidc` lifts the limit. Alternatively, he can set the URL in an MDM profile, the local configuration file or the Enterprise Admin Console, where the limit does not apply. A bootstrap-delivered value for this key is also consent required by default.